**Q: Before I try Claude Fable or Claude Mythos for labeling product reviews: do those families honor a response schema at all? I've only seen Opus, Sonnet and Haiku mentioned.**

Both families support it. The feature is structured outputs, where you send a JSON schema with your Claude API request and the response follows that schema. Three Claude Fable models work with it: `claude-fable-5`, `claude-fable-5-1` and `claude-fable-5-2`. Claude Mythos has four: `claude-mythos-5`, `claude-mythos-5-1`, `claude-mythos-5-2` and `claude-mythos-preview`. For review labeling in the Python SDK, put one of these seven IDs in the `model` argument of `client.messages.parse()`, pass your Pydantic class as `output_format`, and read the labels from `response.parsed_output`.